**How do I move our Slack workspace from our trial Claude organization to the real one? Will anything be lost?**

For Claude Tag, free the workspace first and then pair it again:

1. Find the Claude organization that currently holds the pairing.
2. Have an Owner in that organization disconnect the workspace under **Connected workspaces** on their **Slack** page.
3. Send `@Claude connect` in Slack again for a fresh pairing code, and redeem it on the setup page of the organization you want.

Data will be lost. Disconnecting deletes the workspace's Claude data, including its memory, channel configurations, sessions, and the routines set up in its channels. That deletion can't be undone.